A long context window was part of the explanation that GitLab's Taylor McCaslin gave for the results the DevSecOps company saw on coding tasks. McCaslin, Group Manager of Product, Data Science AI/ML, reported consistently strong performance in "thoughtful, holistic, and contextualized code generation" and in other tasks related to software development. The models in question, as quoted in Anthropic's customer story about GitLab, were Claude 3 models.